**Q: I believe the Claude in Office bootstrap reference server can give someone different skills in Excel than in Word. Is that right, and how does it know which app is calling?**

That's right. Rules in the `RULES` table of `config.py`, which determine an employee's `skills` and `mcp_servers`, can be scoped per Office host. The README for the Python reference server in anthropics/financial-services gives the key and its three values:

```
"app": "word" | "excel" | "powerpoint"
```

The server parses the host from the `X-Claude-User-Agent` header that the Claude Office add-in sends. The README's local curl test uses `claude-word/1.0.0` as that header's value. The first matching rule wins, so the position of an app-scoped rule in the table matters.